# Briefing: cleanup paths in the Zoom plugin's VideoCanvasManager

**Subject.** `VideoCanvasManager` is a C++ class in the Windows Video SDK rendering example of the Zoom plugin, found under `partner-built` in anthropics/knowledge-work-plugins. Built from a parent `HWND` and an `IZoomVideoSDK*`, it owns one child window for each video. Remote users are tracked in `m_userWindows` (windows) and `m_userCanvases` (canvases, which the SDK renders through). Three paths release these resources.

**A subscription fails.** Inside `SubscribeToUser()`, a canvas enters `m_userCanvases` only after `subscribeWithView` reports success. An error is logged, and the fresh window is rolled back:

```cpp
// Cleanup on failure
DestroyVideoWindow(hwnd);
m_userWindows.erase(user);
```

**One user is removed.** `UnsubscribeFromUser()` ignores users who have no window. For the rest, it detaches the canvas with `canvas->unSubscribeWithView(hwnd)`, passing the window that the subscription used, and only afterwards destroys that window. Both maps lose the user's entry, and `UpdateLayout()` runs.

**Everything is removed.** `UnsubscribeAll()` begins with the local user:

```cpp
if (m_selfCanvas && m_selfVideoWindow) {
    m_selfCanvas->unSubscribeWithView(m_selfVideoWindow);
    DestroyVideoWindow(m_selfVideoWindow);
    m_selfVideoWindow = nullptr;
    m_selfCanvas = nullptr;
}
```

One loop then unsubscribes each remote canvas, a second loop destroys each remote window, and both maps are emptied. The class destructor calls this same function, so deleting the manager triggers the full cleanup.

**Order of operations.** In both the single-user and the full teardown, `unSubscribeWithView` comes before the window is destroyed.